The CoCounsel Legal connector for Claude is governed by two sets of terms. One is the organization's agreement with Thomson Reuters for CoCounsel Legal, called the "Agreement." The other is the set of terms on the connector's Claude marketplace listing page, called the "Usage Terms." Installing, enabling, or using the connector counts as accepting these terms for the user's organization. A person who does not accept them must not use the connector.